**Proxy-only egress on my Claude apps gateway won't activate in Kubernetes. What does it need?**

Proxy-only egress (v2.1.277 or later), the mode where the gateway passes unresolved hostnames to your forward proxy, stays off unless the gateway's environment meets all three conditions:

1. `HTTPS_PROXY` or `HTTP_PROXY` is set.
2. `NO_PROXY` and `no_proxy` are both empty.
3. `CLAUDE_GATEWAY_ALLOW_LOOPBACK` isn't turned on.

These come on top of the switch itself, `CLAUDE_GATEWAY_PROXY_IS_EGRESS_BOUNDARY=1`. Check the second condition against what actually reaches the container: if your platform injects `NO_PROXY` or `no_proxy` into pods, set both to an empty value on the gateway container. When a condition fails, the boot log has a warning naming the variable. Use this mode only with a proxy whose allowlist is at least as strict as the gateway's own check.